**Anatomy of an idiomatic `@beta_tool` function (Anthropic Python SDK)**

`@beta_tool` makes a Python function usable as a Claude tool in the beta tool runner. The idiomatic function has a type hint on each parameter and a `None` default on the optional ones. Its docstring opens with a summary line, followed by an `Args:` section that describes each parameter. It is annotated `-> str` and returns a string, for instance from `json.dumps`.

```python
import json

from anthropic import beta_tool


@beta_tool
def create_calendar_event(
    title: str,
    start: str,
    end: str,
    attendees: list[str] | None = None,
    recurrence: dict | None = None,
) -> str:
    """Create a calendar event with attendees and optional recurrence.

    Args:
        title: Event title.
        start: Start time in ISO 8601 format.
        end: End time in ISO 8601 format.
        attendees: Email addresses to invite.
        recurrence: Dict with 'frequency' (daily, weekly, monthly) and 'count'.
    """
    return json.dumps({"event_id": "evt_123", "status": "created", "title": title})
```